**Sending the same brochure with every question**

A travel agency's assistant answers questions about tour brochures, destination photos and a fares dataset. Its developer attaches the same content again on each call to Claude and worries that a better method might tie him to one model.

The Files API fits: he uploads each item once and receives a unique `file_id`. The Files API is available on every model, and referencing a `file_id` works on all models that support the given file type.

In the Messages API, the `file_id` goes in one of three content blocks: `document`, `image` or `container_upload`. The block has to match the file type, so destination photos use `image` blocks and brochures use `document` blocks. An image placed in a `document` block returns a 400 error. Referenced content is priced as input tokens.